**Where can I see which Sign in with Claude connections are active for my app?**

Use the Claude Console with the Admin role, which viewing connections requires. Open your app from the OAuth apps page (https://platform.claude.com/customers/oauth-apps) and go to the **Overview** tab. Its **Linked customers** section lists active connections of every type.

A sign-in connection, the lasting link between your app and one user's Claude account, appears there with the type `individual`. Its row doesn't name the user, so this list alone won't tell you whose link it is. To match a row to a person, get the Connection ID from the **User events** tab and look for that ID on **Overview**. Sign in with Claude is currently a beta.